The developers at a small bakery-ordering startup joke that the little words Claude Code displays while it is busy ought to say "Kneading" and "Proofing". Zoe, the newest hire, wonders if she can make that happen, and for everyone rather than only on her laptop.

Those words are Claude Code's spinner verbs, and they can be customized. Zoe simply asks Claude to do it, choosing whether her verbs add to the default list or replace it. For example:

```
Add Kneading and Proofing to my spinner verbs
```

Had she wanted only baking words, she would ask Claude to replace the default list instead. To share the verbs with her team, she checks `settings.json` into source control.